**Briefing: Process Street on the Claude marketplace**

Process Street has a listing on the Claude marketplace at claude.com, at the address https://claude.com/marketplace/plugins/process-street. The listing carries the tagline "Explore and update your Process Street data" and offers an "Add to Claude" option for adding the integration.

*What it covers.* According to the listing, the integration works with five kinds of Process Street information: workflows, runs, tasks, users and data sets. A user can ask questions about any of them, and the listing says the user can also "take action on them safely." The two halves of the tagline match these two uses, since exploring corresponds to asking questions and updating corresponds to taking action.

*What it can do.* Six activities are named in the listing. Three of them are about looking at information:

- retrieving workflow details
- inspecting run history
- checking task status

The other three change something in Process Street:

- updating form fields
- triggering new runs
- completing tasks

*The stated benefit.* The listing describes the result as "real operational context and a controllable, auditable way to work inside your existing processes." It adds that this makes it easier for teams to get answers and take action directly within Process Street. These descriptions of safety, control and auditability are the listing's own claims about the integration.